# A proxy or load balancer that cuts off the compaction summary

Between Claude Desktop on third-party (3P) and the model there can be a proxy or load balancer that closes the summary response early, so that compacting (summarizing the conversation to shorten it) fails. To confirm this cause, open the LLM gateway's logs and read the response to the final `POST /v1/messages` call that the session made before failing. An early close shows up as `504`, `524`, or a timeout.